Two fallbacks exist when a Claude model on Amazon Bedrock's `bedrock-runtime` can't accept system instructions partway through a conversation. The instructions can move into the top-level `system` field, or the application can move to a supported model. Anyone running Claude Sonnet 5 faces this choice, as that model lacks the feature. The feature is called mid-conversation system messages, and InvokeModel provides it on select models only.